# Decision guide: which kind of Claude Code artifact fits the job?

Claude Code can publish its output as an artifact, a live page on claude.ai (Pro, Max, Ultra, Team, and Enterprise plans). Because an artifact is a web page, the scope is anything you can express in HTML, CSS, and inline JavaScript. Three common needs map to three patterns.

**Reviewers need to understand a change.** Ask for a walkthrough. The page renders a diff or a design change and places annotations beside the relevant lines. Reviewers then read your reasoning next to the code and don't have to reconstruct it from a description.

```text
Make an artifact that walks through this PR. Render the diff with margin annotations and color-code findings by severity.
```

**You have to choose among options.** Ask for several variants on one page and evaluate them against each other. Layouts, copy, API shapes, and implementation plans all suit this.

```text
Make an artifact with four distinctly different layouts for the settings panel. Vary density and grouping, and lay them out as a grid with a one-line tradeoff under each.
```

**You are searching for the right value.** Ask for sliders, toggles, or input fields bound to the thing being adjusted, and explore values directly instead of describing them in words.

```text
Build an artifact with sliders for the easing curve, duration, and delay so I can try values on this transition. Show the animation live as I move them.
```

An internal tool that needs a backend is a different case: deploy it on your own infrastructure instead of publishing an artifact.